Abdul added a first settings file to a bare remote server so that his team's checks would run there. Afterward, restrictions that the Claude app used to impose on work on that server seemed to vanish.

In a Claude Desktop SSH session, Claude Code reads the remote machine's managed settings. When a machine has no managed settings file or MDM (mobile device management) policy yet and an administrator adds managed settings, limits from Claude Desktop's own policies can stop applying in Claude Code. To keep them in effect, Abdul includes this key in the settings that he adds:

```json
{
  "parentSettingsBehavior": "merge"
}
```

If his organization also delivers server-managed settings, Claude Code reads `parentSettingsBehavior` from them alone in sessions that they govern. For Desktop's limits to apply in those sessions too, he follows Claude Code's guidance on letting an embedding host add policy, which says what else the key lets through.